**Where Claude was authorized for FedRAMP High and IL2 in April 2025**

Federal agencies and defense organizations that had to meet strict compliance requirements gained a way to use Anthropic's models, the company said on April 2, 2025. Its article named two authorizations for their workloads, FedRAMP High and IL2. The platform on which Claude received them was Vertex AI, from Google Cloud.